Developers working in Python, C# or Go who want to see reference code for serving Agent Skills over the Model Context Protocol (MCP) have a pull request to study in each language's official SDK. For Go it is go-sdk#1238, for C# it is csharp-sdk#1856, and for Python it is python-sdk#3485. These three are the SDK implementations named by the Skills Extension, SEP-2640, which was created on 2026-04-23 and exposes each file of a skill directory as an MCP resource.